Can the rule that gives a CI job organization-admin rights be written in Terraform? An engineer at a video captioning company tries it, because every other piece of her Claude API setup is already code.

It can't be managed that way. A Workload Identity Federation rule has an `oauth_scope`, which limits what the resulting access token may do. Through the API, only two values are possible: `workspace:developer` and `workspace:inference`. A rule with any other scope, `org:admin` included, is managed in the Claude Console.

She divides the work accordingly. The deployment rule stays in Anthropic's Terraform provider as an `anthropic_federation_rule` containing:

```hcl
oauth_scope = "workspace:developer"
```

She creates the `org:admin` rule in the Claude Console. To manage organization resources, that rule must target a service account whose `organization_role` is `admin`; the default, `developer`, isn't enough.